**Why is Cowork greyed out for me?**

*My company has Claude Enterprise, and my teammate uses Cowork all day. On my account it's grey and says "Contact your admin to request access to this feature." Is something broken?*

Most likely nothing is broken. That is the restricted state in Claude Enterprise's role-based permissions. Admins create custom roles that grant specific features and assign those roles to groups of members. When none of your custom roles grants a feature such as Cowork, you see it greyed out with exactly that message: "Contact your admin to request access to this feature." A member whose role grants Cowork sees it working normally, which fits your teammate's experience. To get access, ask your admin.